Sofia's company has an in-house API, workloads on AWS, data on Google Cloud and an OAuth server. As cloud administrator, she wants Claude to reach all four without storing long-lived secrets, and she needs to know where each trust rule lives.

Claude Tag's Federated agent access fits, because Claude proves who it is with a signed identity token (a JWT) instead of a stored credential. Each destination enforces the token's values in its own way:

- A gateway she runs verifies the token itself.
- An AWS role pins the values in its trust policy, which matches on `sub` and `aud` only.
- A Google Cloud identity pins them in an attribute condition, which can read `sub` or `tenant`.
- An authorization server accepts the token as a JWT bearer grant.

All four must check the subject or `tenant`, because one issuer serves every Claude Tag organization.